**`terminal prompts disabled` and `Cannot prompt because user interactivity has been disabled`**

Both messages can show up during a Claude Code watch, the work that Claude keeps doing on a pull request after `/ship` or `/steward`. They mean that git needed a sign-in for the remote and had no way to ask you for one. To fix it, open a second terminal in your checkout and save a sign-in that git can use without asking. The exact shell commands depend on which message you saw and on your code host.